**Slides, guidance and practice for a pK-12 AI Fluency session**

A person running an AI Fluency workshop for pK-12 educators needs something to project, something to lead from and something to hand out. A deck covers the first need, a facilitator guide covers the second and a learner workbook covers the third. These three ready-to-use pieces make up the Train the Trainer kit in the Claude Academy course "AI Fluency for pK-12: Train the Trainer".